The `type` field is one of the fields in the example response of the Claude API's Get Workspace Member endpoint, which retrieves a user's membership in a Workspace. Its value there is the string `"workspace_member"`, written in lowercase with an underscore.

```json
{
  "type": "workspace_member",
  "user_id": "user_01WxYzAbCdEfGhJkMnPqRsTu",
  "workspace_id": "wrkspc_01AbCdEfGhJkLmNpQrStUvWx",
  "workspace_role": "workspace_admin"
}
```